**Walkthrough: a production alert at Insight Health**

Insight Health makes MagicDocs, an AI referral coordinator for specialty medical practices. MagicDocs reads inbound patient documents (faxes, referrals, prior-authorization requests, labs, and medical records), extracts the clinical details, matches each document to the right patient, and writes structured data into the EHR. Anthropic reported in September 2026 that the company served 1,100+ practices across 56 specialties.

Two agents shared its high-volume production alerts channel in Slack, with deliberately different access. Claude Tag, Anthropic's beta product that puts Claude in Slack as a teammate, saw the codebase and Linear. Zeus, which Insight Health built on the Claude Agent SDK, ran on the company's Claude API organization covered by a Business Associate Agreement (BAA). That let Zeus query production data, and it masked protected health information (PHI) before anything reached Slack.

An alert moved through these stages:

1. The alert arrived in the channel.
2. The agents investigated by querying production data, checking the code and recent deploys, and comparing past tickets, posting progress in the thread.
3. With the root cause identified, they opened a draft pull request and monitored the tests.
4. An engineer reviewed and merged.

Claude Tag's channel memory helped along the way: it could recognize a new complaint as a known issue with a fix pending, recall investigations from weeks earlier, and follow standing instructions unprompted.

According to Anthropic's article, 97% of alerts in Insight Health's critical alert channel had closed without an engineer stepping in since Claude Tag went live. Co-founder and CTO Saran Siva said: "Everyone in the Slack channel sees both agents' reasoning and how they divide the work." He added that this transparency builds trust and teaches the team how to get the most value out of the agents.